A karaoke venue's playlist agent runs tools on a back-office server, and everything the process prints is forwarded to a log search service. Looking up an error, the developer finds whole conversations and command outputs there. He wonders whether Anthropic can trim them or set an expiry.

Anthropic cannot. With self-hosted sandboxes in Claude Managed Agents (beta), conversation content and tool outputs pass through the worker, the developer-run process that serves sessions, and stay in the developer's environment. After delivery, Anthropic has no visibility into what the worker does with that content, and it is outside Anthropic's data lifecycle controls.

Retaining, redacting or deleting the logs is his to implement under his own policies, for example by filtering what the worker prints and setting an expiry in the log service. The per-session `secret` credential must never be logged.